**Turning on thinking narrows sampling on four Claude models**

A low temperature that works on Claude Opus 4.6 starts returning a 400 error once thinking is on. In Claude API version `2023-06-01`, Opus 4.6, Sonnet 4.6, Opus 4.5 and Haiku 4.5 allow wide sampling only when they aren't thinking: 0–1 for `temperature`, 0–1 for `top_p`, and 0 or more for `top_k`. Thinking reduces the choices to exactly 1 for `temperature` and 0.95–1 for `top_p`, and it rules out `top_k`. These fields are accepted because thinking is off:

```json
{
  "model": "claude-opus-4-6",
  "thinking": {"type": "disabled"},
  "temperature": 0.2
}
```